`google_cloud::Client` is the Rust SDK client for Claude Models on Google Cloud (Anthropic managed). It's in beta. The client resolves your Google credentials and builds the base URL from your project, location and workspace ID. Setting it up takes two Cargo commands, one for the `anthropic` crate with the `google-cloud` feature and one for `tokio`:

```bash
cargo add anthropic --features google-cloud
cargo add tokio --features macros,rt-multi-thread
```